Curators at a museum ask Claude to search the collection catalog, and the museum's developer wants to record what each search returned. His service sees the query going out but no records coming back.

He is reading tool call frames from Inference hooks (Claude Enterprise only), the requests that Anthropic sends to an AI security server when Claude produces tool calls. Such a frame holds each call's arguments, not its result. A result reaches the server only when it is sent back to Claude in a later prompt frame, the request that carries the conversation transcript. There it normally appears in a `tool_result` block.

Two exceptions affect his record. In Claude Code and Cowork, a result that arrives while Claude works on something else can come in a `text` block of a `user` message instead. Some results are also replaced by a placeholder or left out, so the record may be incomplete.